**Q: I'm wiring up Zoom's IM directory group APIs. They're part of Team Chat, so the OAuth scopes start with `team_chat:`, right?**

No. The Zoom plugin in Anthropic's knowledge-work-plugins repository (`partner-built/zoom-plugin`) includes a granular OAuth scopes reference, drawn from Zoom's developer docs, that maps each Zoom API endpoint to the scopes it uses. The IM Groups table sits under Team Chat, but its scopes begin with `contact_group:`. Every IM directory group endpoint appears twice, once with an `:admin` scope and once with a `:master` scope, and none has an unsuffixed scope. "List IM directory groups", for example, is listed with these two:

```
contact_group:read:list_groups:admin
contact_group:read:list_groups:master
```